Fatima maintains an open-source library and clears out finished Claude Code jobs on Fridays. She used to inspect each job's separate git checkout by hand before deleting anything, fearing both lost commits and leftover directories.

Those checkouts are git worktrees used by background sessions, the unattended conversations listed in agent view (`claude agents`, in research preview). Claude Code v2.1.208 changed what deleting a session did to its worktree. Deletion began removing the worktree even after the session had moved it onto a different branch. In two cases, however, Claude Code began keeping the worktree together with the session's row: when the worktree had commits that weren't pushed anywhere, and when another session claimed it. Previously such a delete could destroy the commits or orphan the worktree. If a row stayed after Fatima's delete on that version, unpushed commits or a second session's claim were the conditions to check.